**I'm new to all this and I don't really write software. Would Kenta Yamamoto's talk at Code with Claude only cover programming, or what does he actually share?**

It reaches past programming, according to its description. In "Code less, query more with sub-agents and data", Kenta Yamamoto of primeNumber shares two things. The first is what the description calls an Orchestrator + Sub-agent pattern, which pairs an orchestrator with sub-agents and is described as scaling beyond coding. The second is "an honest log of wins and misses", so the session covers what went wrong as well as what worked. The background to the talk is the 30 days he spent going all in on Claude Code sub-agents. The session is presented in Japanese.